**I figured the server would block me from deleting a session that still has a workflow going, so my cleanup script just tries and ignores errors. Is that okay?**

No, because the refusal is only one of two possible outcomes. In Claude Managed Agents (beta), while a dynamic workflow run (a multi-thread job the agent started) is open, an archive or delete request might be refused with a 400, whose `error.details.error_code` can be `"workflow_run_open"`. The server might instead accept the request and end the run. Either can happen whatever status the session reports, so checking the status first doesn't tell you which you'll get. Your script could therefore end work you wanted finished. Send neither an archive nor a delete while a run's work still matters to you.